**Q: My web search request came back with stop_reason set to pause_turn and no finished answer. Should I just rerun the original prompt from scratch?**

There's no need to start over. A `stop_reason` of `pause_turn` means the Messages API paused a long-running turn, and you can let Claude continue it.

Take the content of the response you received and send it back as an assistant message in a follow-up request. Include the same tools as before, so the web search entry (named `web_search`) stays in your `tools` list. Claude then continues the turn.

Most web search requests finish in one request, since Claude usually does all its searching there, but code that uses the tool should still check for `pause_turn` and handle it this way.